A community organizer hosted an online town hall where attendees typed questions instead of speaking. Afterwards she wants those typed messages, and the volunteer handling the files also finds a second JSON file that is not the transcript.

The file types reference in the Recording & Transcription guide of the Zoom plugin for Claude explains both. Among Zoom cloud recording files, the CHAT type is a .txt file of chat messages, which is where the typed questions belong. The TIMELINE type is a .json file of meeting timeline events.

TIMELINE has the same .json extension as the TRANSCRIPT type, the transcript with timestamps, but its contents differ. The guide's examples identify files by the `file_type` field on each entry of `recording_files`, so the volunteer looks for the entries of type CHAT and TIMELINE.